The IAM policy for STS-based Workload Identity Federation (WIF) to the Claude API allows one action, `sts:GetWebIdentityToken`, on resource `*`. Attach it to the IAM role that the Lambda function, EC2 instance, or ECS task runs as, so that the role can request STS identity tokens:

```json
{
  "Version": "2012-10-17",
  "Statement": [
    {
      "Effect": "Allow",
      "Action": ["sts:GetWebIdentityToken"],
      "Resource": "*"
    }
  ]
}
```